Adding a webhook URL to Zoom, or making changes to it, causes Zoom to POST a validation request that the server has 3 seconds to answer. The JSON body can be recognized by `event: "endpoint.url_validation"`; it also holds `payload.plainToken` and a timestamp in `event_ts`.

```javascript
if (event === 'endpoint.url_validation') {
  return handleCRC(req, res);
}
```

The Zoom plugin's `webhook-server.md` example, in Anthropic's knowledge-work-plugins repository, calls this exchange CRC validation, short for Challenge-Response Check.